A wedding-planning agent on the Claude API caches well for several turns, then pays full input price again at unpredictable points. Its harness adjusts settings as the job moves from venues to seating charts.

Audit the loop for prompt-cache breakers, changes that stop the cached prefix from being reused in the middle of a task:

- dynamic content placed above a cache breakpoint
- changing `thinking` or top-level `effort` between requests (treat either as starting the cache over)
- setting or changing a structured-output format
- switching `speed`
- changing a task budget mid-task
- every context-editing pass
- a thinking block that the API drops, which changes the messages cache from that block onward
- switching models mid-conversation, since caches are per-model

If the harness sets a structured-output format only for the seating chart, or swaps models for it, that request is where the miss occurs.